Traffic to your inference provider, meaning the model calls that a self-hosted Claude Managed Agents server makes, can fail in four cases after an upgrade from 0.16.0 or earlier. Two involve a proxy: it adds `cache_control` to model calls, or it filters requests to the Claude API. The other two involve an `anthropic-messages` model gateway: it rejects streaming, or it rejects web tools. Check for each case if a proxy or model gateway carries your server's traffic.